**Q: Could someone show me a complete request for listing an MCP server's tools? I can't work out where my client's name and the protocol version are supposed to go.**

They go in `params._meta`. This is the example `tools/list` request from the Model Context Protocol (MCP) 2026-07-28 schema:

```json
{
  "jsonrpc": "2.0",
  "id": "list-tools-example",
  "method": "tools/list",
  "params": {
    "_meta": {
      "io.modelcontextprotocol/protocolVersion": "2026-07-28",
      "io.modelcontextprotocol/clientInfo": {
        "name": "ExampleClient",
        "version": "1.0.0"
      },
      "io.modelcontextprotocol/clientCapabilities": {}
    }
  }
}
```

Three keys sit inside `_meta`, each prefixed with `io.modelcontextprotocol/`. The `protocolVersion` key holds `"2026-07-28"`, the `clientInfo` key holds the client's `name` and `version`, and the `clientCapabilities` key is an empty object in this example. None of that metadata appears at the top level of the message, which holds only `jsonrpc`, `id`, `method` and `params`.